`return_code` indicates success or failure for code that Claude ran with the Claude API's code execution tool. The tool runs server-side in a sandboxed container and automatically gives Claude `bash_code_execution` for running shell commands. The output comes back in a `bash_code_execution_tool_result` block, interleaved with `text` and other tool blocks in the response, and `return_code` in that block is the value to check.